Saving a session's file as `output.txt` takes a file ID, a fetch and a binary write. With Claude Managed Agents in Ruby, the ID comes from `files`, the result of `client.beta.files.list` called with the session ID as `scope_id:` and `betas: ["managed-agents-2026-04-01"]`. The write is `File.binwrite`, fed by reading the response. The fetch between them is the beta method `client.beta.files.download`:

```ruby
content = client.beta.files.download(files.data[0].id)
File.binwrite("output.txt", content.read)
```

`files.data[0]` selects the first file in the listing.